Entendre, as described in its listing in Anthropic's Claude marketplace, gives users a set of accounting tasks they can carry out in a conversation with Claude. The listing says users can browse accounts, query transactions and review balances. It also names classifying activity, creating journal entries and generating reports. According to the same listing, users can keep their general ledger in sync, and they do not need to export data or switch tools to do so.